**Troubleshooting Update Session for Managed Agents on Amazon Bedrock**

These entries cover `POST /anthropic/v1/sessions/{session_id}`, the beta endpoint that updates a Claude Managed Agents session on Amazon Bedrock. The `budget` field mentioned below is the session's enforced spend ceiling.

**A 400 error after changing `agent.tools`.** Look through the `configs` entries for `web_fetch` or `web_search`. Neither tool is supported on Amazon Bedrock, and an entry that names one fails the request. Remove the entry and send the list again.

**A 400 error after sending a new budget object.** Two checks apply to an object. Its `max_list_cost` must be above the list cost that the session has already consumed; an equal or lower value is rejected. The object is also rejected if the session has used a model with no list price. Sending `"budget": null` bypasses both checks, though it removes the budget for good, and it does nothing on a session without a budget.

**A 400 error that names `budget`, even for `null`.** This happens when the service does not support the field. Nothing from the request was saved, and retrying will not help. Resend the other changes without `budget`; the session keeps its existing budget.

**The budget update succeeded, but no sandbox came up.** In a session with an `s3_mount` or `s3_object` resource, work restarted by a budget change also starts the sandbox when none is running, and the update succeeds whether or not that start works. Check the `session.error` events. They report a failed mount or copy, or a `working_directory` that cannot be created, and they can report other causes.